**The parent's Compliance API is off, yet some calls succeed. Is that a bug?**

*I understood that turning off the Claude Compliance API makes every endpoint fail. Our parent organization has it off, but our linked Console org still gets results from some endpoints.*

That is expected if yours is a linked Claude Console organization with Enterprise Frontier Safeguards. Ordinarily, while the API is off, each endpoint returns a 400 `invalid_request_error` with the message `Compliance API is not enabled for this organization`. This kind of organization is the exception: a specific set of Compliance API endpoints continues to work for it while the parent organization's Compliance API is off. The exception covers that set only, so don't count on it for every endpoint.